Fewer permission prompts for common read-only operations was the aim when Claude Code 2.1.72 (March 10, 2026) began auto-approving `lsof`, `pgrep`, `tput`, `ss`, `fd`, and `fdfind`. Three days earlier, version 2.1.71 (March 7, 2026) had done the same for `fmt`, `comm`, `cmp`, `numfmt`, `expr`, `test`, `printf`, `getconf`, `seq`, `tsort`, and `pr`. Both sets of commands joined the bash auto-approval allowlist.